**Q: Am I right that the clinical-trial-protocol-skill saves its working data as plain files in a folder I can open?**

Yes. Anthropic's clinical-trial-protocol-skill stores all of its analysis data as JSON or markdown files, which it calls waypoints, in a `waypoints/` directory. Among the JSON files, `intervention_metadata.json` holds the intervention information, status and initial context. `01_clinical_research_summary.json` records similar trials, FDA guidance and recommendations. `02_protocol_metadata.json` contains the protocol metadata, and `02_sample_size_calculation.json` contains the statistical sample size calculation. The markdown files in the same directory carry the protocol text itself. If a run is interrupted, the skill's workflow automatically resumes from the waypoints that already exist.